**Q: I'm fairly new to this. If I follow a vendor's API docs carefully, my integration should hold up in production, right?**

Only for some integrations. In "How to integrate APIs seamlessly" (October 27, 2025), Anthropic says that building from optimistic, documentation-based assumptions works for simple integrations with forgiving APIs. Production, however, reveals behaviors the documentation never described. Anthropic's examples are rate limits that vary by endpoint, authentication headers that expire in the middle of a request, and webhook retries that arrive out of order (a webhook is a message the vendor sends to your service when an event occurs). By the time a team spots these patterns, the article notes, users are already experiencing failures.